**Q: I already have webcam capture working with the Zoom Meeting SDK. Screen share capture uses the same renderer interfaces, doesn't it?**

It does. The Windows guide in the partner-built Zoom plugin for Claude (anthropics/knowledge-work-plugins) states that video capture and share capture both use `IZoomSDKRenderer`, the object that subscribes to a user's frames, and `IZoomSDKRendererDelegate`, the interface you implement to receive them. What differs is the data type and where the frames originate. Video capture uses `RAW_DATA_TYPE_VIDEO` and comes from a webcam, while share capture uses `RAW_DATA_TYPE_SHARE` and comes from a screen, window or app. In the guide's example the share subscription looks like this:

```cpp
err = createRenderer(&g_shareRenderer, g_shareDelegate);
err = g_shareRenderer->subscribe(userId, RAW_DATA_TYPE_SHARE);
```